**A transcript that contains `</script>`**

Eval transcripts can hold any text, including something that looks like a closing script tag. When an extra eval or hillclimb page built with the `claude-api` skill's tooling carries such data as JSON in a `<script>` block, two habits keep it inert. On the way out to the screen, the page assigns values through `textContent` and never through `innerHTML`. On the way into the file, each `<` is written as `\u003c`, so that text is stored like this:

```json
{"content": "\u003c/script>"}
```